**I'm new to this. If I add Claap to Claude, do I need a new workspace, and will Claude see my colleagues' private spaces?**

A new workspace isn't needed, because the Claap plugin in the Claude marketplace works with the Claap workspace the user already has. Private spaces also stay private. Claap's listing states that every call is scoped to one workspace and to the user's own permissions. In practice, Claude sees exactly what that user sees in Claap, so anything hidden from the user in Claap is hidden from Claude as well.